Volunteers at an amateur observatory maintain their image-calibration procedure on GitHub beside the processing scripts. They also want the agent to produce PDF observing reports. The maintainer assumes he must write routing code that decides which guidance to load.

No router is needed in Claude Managed Agents. Skills, which are reusable filesystem-based packages of expertise, reach an agent in two ways, and the agent uses them automatically when they are relevant to the task.

- **Attached:** entries in the agent's `skills` array, such as `{"type": "anthropic", "skill_id": "pdf"}` for the reports.
- **Loaded from GitHub:** a repository mounted on the session through the `github_repository` resource. Its root `.claude/skills` directory is scanned at session start.

The calibration procedure goes in `.claude/skills/calibration/SKILL.md`. Discovery reaches one directory level deep, so a bare `.claude/skills/SKILL.md` or a more deeply nested skill is not found.